# Briefing: research rules behind an AI regulation gap analysis

**Subject:** the reg-gap-analysis skill in the AI Governance plugin of Anthropic's claude-for-legal repository.

**Starting rule.** Hardcoded reference tables for specific regimes are not to be relied on. Claude researches the text currently in force for every regulation in scope, cites primary sources with pinpoint references, and leaves ambiguous points flagged for an attorney's judgment.

**Questions the research answers.** It identifies the obligations that fall on the company's role, whether provider/builder, deployer, importer or distributor. It places the system in a tier using the regime's own classification, separates live dates from phase-in dates, and looks for delegated acts, implementing acts or regulator guidance that shape interpretation. Builder contexts add a search for model-level obligations: technical documentation, training data transparency, copyright compliance and systemic-risk testing. Any use case in the company's registry of AI uses that might touch a prohibited-practice category is flagged critical, and the enforcement date does not change that.

**When results are thin.** Under the "no silent supplement" rule, a configured research tool (Westlaw, EUR-Lex, regulator sites or a firm platform) that returns few or no results ends the search for the moment. Claude reports what turned up and must ask before drawing on web search or model knowledge. Four choices are offered: broaden the query, try another research tool, search the web with results tagged `[web search — verify]`, or flag the point as unverified and stop. Accepting lower-confidence sources is a lawyer's decision.

**How findings are filed.** Each requirement lands in one of eight categories: transparency (disclosures of AI use), impact assessment (pre-deployment documentation), human oversight (review, override, appeals), accuracy/testing (bias testing, validation), governance (registration, records, responsible persons), vendor flow-down (obligations down to or up from AI vendors), prohibited practices (outright bans) and rights (what affected parties can invoke).